The backend of a bike-rental app is written in Python and already describes its data with Pydantic classes. Its developer would like Claude's reading of rider feedback to arrive in one of those shapes, and she has been pasting field lists into prompts by hand.

Structured outputs, which makes Claude's response follow a JSON schema, accepts such a class in the Claude API Python SDK. She defines a `BaseModel` subclass and hands it to `client.messages.parse()` as `output_format`:

```python
from pydantic import BaseModel

client = Anthropic()

class Classification(BaseModel):
    category: str
    confidence: float
    tags: list[str]
    sentiment: str

feedback_text = "Great product, but the delivery was slow."
response = client.messages.parse(
    model="claude-opus-5-6",
    max_tokens=1024,
    output_format=Classification,
    messages=[{"role": "user", "content": f"Classify this feedback: {feedback_text}"}],
)
```

The value given to `output_format` is the class itself. The call still takes `model`, `max_tokens` and `messages`.